Self-hosted sandboxes are a beta part of Claude Managed Agents and use the beta header `managed-agents-2026-04-01`. They are offered in beta on the Claude API, on Claude Platform on AWS, and on Claude Models on Google Cloud (Anthropic managed). The Google Cloud offering carries an extra condition: you write your own worker, and that worker calls the Environments Work endpoints.